Code `cmek_key_unreachable` marks a retryable failure on the Claude Messages API. It is returned with a 503 status when Anthropic couldn't reach the customer-managed encryption key (CMEK), the key held in the customer's key management service, and the caller can send the request again. The Message Batches API behaves differently: it retries such requests itself until the key is available or the batch expires.